`subagents` and `workflows` both default to enabled under the `multiagent_20261001` type in Claude Managed Agents (beta; this type isn't available on Amazon Bedrock). A block that sets only `advisor`, the model consulted for guidance, therefore still lets the agent delegate to inline agents and start workflow runs. Disabling both, as in this Python SDK call, leaves an agent that does all the work itself with only an advisor.

```python
agent = client.beta.agents.create(
    name="Backend engineer",
    model="claude-sonnet-5",
    system="You implement backend features end to end. Consult the advisor before major backend design decisions.",
    multiagent={
        "type": "multiagent_20261001",
        "advisor": {"type": "enabled", "model": "claude-opus-5-6"},
        "subagents": {"type": "disabled"},
        "workflows": {"type": "disabled"},
    },
)
```